To place one Claude Enterprise group's time at limit, the work behind it, and the members' view of that work side by side, an admin lets each answer point to the next data source. Finding the group most often at its spend limit is the Usage page's job. What that group works on, with spend attached, comes from a smart report scoped to it; these reports are off by default and aren't meant for individual performance evaluation or employment decisions. The value members place on the work is gathered last, through a survey.